**Three Ways to Spot an Anomalous Agent: A Comparison**

Anomaly detection means identifying where an AI agent departs from its expected behavior. Anthropic's Zero Trust for AI agents guide describes it at three capability tiers, each building on the one before.

| | Foundation | Enterprise | Advanced |
|---|---|---|---|
| Method | Threshold-based alerts for obvious deviations | Statistical anomaly detection with tunable sensitivity | Machine learning-based behavioral analysis with contextual awareness |
| What it examines | Metrics like API call rates, data access volumes and error frequencies | Unusual patterns, correlated across multiple metrics | Behavior in context, including time of day, user activity and business cycles |
| Distinctive practice | Every alert passes through an automated first-pass investigation before a human sees it | Sensitivity is adjusted to balance detection rate against false positives | Models are trained on normal agent behavior |

The Foundation approach raises an alert when a defined threshold is exceeded, which suits obvious deviations. Enterprise applies statistical methods to find unusual patterns and links anomalies that appear in several metrics. Advanced exists to catch the subtle anomalies that threshold-based approaches miss.

All three methods share a prerequisite. According to the guide, anomaly detection depends directly on established behavioral baselines, meaning a picture of how the agent normally acts. An organization without that picture has no reference point for deciding what counts as abnormal. Stronger baselines make detection more effective at separating genuine threats from routine variation.